**Q: I've built a few agents, and my rule of thumb is to hand a step to a subagent when it returns a lot of text that I mostly throw away. Does that line up with Anthropic's guidance?**

It does. Anthropic's January 23, 2026 article "Building multi-agent systems: When and how to use them" says context isolation, where a subagent works in its own separate context, is most effective when subtasks generate high context volume (more than 1000 tokens) but most of that information is irrelevant to the main task. The article lists two further conditions beyond yours. One is that the subtask is well-defined, with clear criteria for what information to extract. The other covers lookup or retrieval operations that require filtering before use.